A patent litigator defending a lighting manufacturer has two old publications on her desk. One describes most of what the asserted claim covers, and the other supplies the remaining piece. Her client asks whether this proves the invention was already fully known.

Step 6 of the patent workflow in the `/claim-chart` skill, part of the litigation-legal plugin in Anthropic's claude-for-legal repository, sets the threshold for invalidity charts. Anticipation under §102 requires every element of the claim in a single reference. In the skill's words, "Partial across references is §103." Her two publications together therefore make an obviousness case under §103 and not an anticipation case, because neither one contains every element alone. The chart uses different mapping labels for the two theories: `anticipation` when one reference has every element arranged as claimed, and `obviousness-combination` when a secondary reference supplies the missing element.